Six months into maintaining a museum's audio-guide script generator, a new engineer notices the word "legacy" next to the model that the service calls, Claude Opus 4.6. She wonders whether the tour scripts are about to stop arriving.

They are not. Claude Opus 4.6 (`claude-opus-4-6`), released on February 5, 2026, has the lifecycle status Active (legacy). It remains available, so the generator can keep sending requests to it. The legacy label tells her that it is no longer the current Opus model. That position belongs to Claude Opus 5.6, and Anthropic recommends that users of Claude Opus 4.6 consider migrating to it.

Her practical step is to leave production running and read the Claude Opus 5.6 migration guide, which covers what changes when moving from Claude Opus 4.6.